A recruiter has just installed an AI coding tool and is staring at an empty prompt. She would like a first request that tells her what the tool does without putting real work at stake.

Austin Lau, a growth marketer at Anthropic, made his first Claude Code project a toy. "The very first thing that I actually got Claude to do was make me a very simple calculator app just to see how it would respond," he recalled in Anthropic's January 2026 article. By his account, Claude created the back end and a simplistic front end, then told him how to run it. The point of the calculator was to observe how Claude worked, not to solve a marketing problem. According to the article, the small experiment changed his perspective on what he could achieve across his work tasks.